**Onboarding letter: what you can build with Claude on Vertex AI**

Welcome to the team. Our services call Claude through Google Cloud Vertex AI, which Anthropic's docs name "Claude Models on Google Cloud (Google managed)". The similarly named Anthropic managed offering is a separate one, and this letter does not describe it.

Start with what you can use freely. These features are generally available (GA) on Vertex AI and equally on the Claude API, Claude Platform on AWS, Amazon Bedrock and Microsoft Foundry: Messages, streaming, tool use, PDF input, citations, search results content blocks, token counting, 1M context windows, 5-minute and 1-hour prompt caching, extended thinking, adaptive thinking and effort, and the bash, text editor and memory tools. Should code move to Bedrock, remember that Claude Fable 5.2, Claude Mythos 5.2, Claude Opus 5.6 and Claude Sonnet 5.6 run there on `bedrock-runtime` only, under that endpoint's limits.

Structured outputs, strict tool use and async tools are GA on all five as well. Async tools work for custom tools only. Structured outputs and strict tool use are off limits for Claude Fable and Claude Mythos models in a CMEK (customer-managed encryption keys) organization.

Compaction, context editing and OpenTelemetry SDK spans, which the SDKs emit in our application, are available to us in beta, as on the other four platforms.

Please do not design around the following, because Vertex AI has none of them: Message Batches, the Files API, the Models API, Managed Agents, self-hosted sandboxes, Agent Skills in the Messages API, programmatic tool calling, the MCP connector, message threads, `inference_geo`, OpenTelemetry API spans, web fetch, code execution and the advisor tool. Our only server-side tools are tool search and the basic `web_search_20250305`, which has no `_20260209` dynamic filtering.